**Four exercises on web access in Claude Managed Agents, with answers**

The exercises concern `web_search` and `web_fetch` in the toolset `agent_toolset_20260401`. A tool's own list is the `allowed_domains` or `blocked_domains` field on its `configs` entry.

**1.** The organization restricts domains to `example.com` and `arxiv.org`. The agent's `web_search` entry allows only `arxiv.org`. Which results appear?

*Answer:* Results from `arxiv.org` alone. When organization domain restrictions are set, a search result has to be allowed by the organization's list and by the tool's list.

**2.** `web_fetch` requests a URL that both lists permit, but the site redirects to a host the organization excludes. What does the agent receive?

*Answer:* An error result. Fetch fails for the requested URL, or for any URL a redirect leads to, if either list excludes it.

**3.** The environment uses `limited` networking. A documentation host appears in the fetch tool's `allowed_domains` but is not matched by the environment's `allowed_hosts`. Does the fetch succeed, and what would search do?

*Answer:* Fetch returns an error result, and search omits results from that host, because `limited` networking extends `allowed_hosts` to both web tools. Had `allowed_hosts` listed no hosts at all, the agent would get no pages and no search results from anywhere.

**4.** The fetch entry below is used on a long HTML article and then on a PDF. Which is capped?

```json
{ "type": "web_fetch", "name": "web_fetch", "enabled": true, "max_content_tokens": 20000 }
```

*Answer:* The article. `max_content_tokens` is a positive integer that limits fetched text content entering context, and binary content such as PDFs falls outside it.